**Has EFS left beta yet? And is it S3 only?**

*My manager wants a short summary before we plan around it. I'd heard it was a finished product that only works with Amazon buckets.*

Neither part is accurate. Enterprise Frontier Safeguards (EFS) is in beta, and its customer-owned storage supports buckets in Google Cloud Storage as well as Amazon S3.

For the summary, also note the terms. EFS is available under your organization's agreement with Anthropic, such as the Internal use only terms, the Commercial Terms of Service (https://www.anthropic.com/legal/commercial-terms), and the Service Specific Terms (https://www.anthropic.com/legal/service-specific-terms). Those are examples, so check which agreement your own organization has with Anthropic.